The **Artifacts** page is where you reopen designs and slide decks made with Design and Slides (beta, turned on by administrators, version 6.6395.0 or later) in Claude Desktop for Claude for Government. Click **Artifacts** in the sidebar, then click the design or deck to open it. With Cowork, the same page also lists your other artifacts, which are the interactive pages that Claude builds for you.